At an aquarium-maintenance company, agents reorder salt and filters through connected tools. A developer has loaded last night's database copy into a spare database and wants to click around in it, so he drafts a config that points a second instance of the app at it.

With self-hosted Claude Managed Agents, that step is unsafe. A server started on the `_restored` database, the one used to test a backup, would pick up the turns that were unfinished in the backup and run them again. It would make calls to the company's inference provider and MCP servers, so an interrupted reorder could be attempted a second time. For a deployment that uses the Files API, stored files could be deleted too.

An error-free load is already the passing result. He should drop the `_restored` database without ever starting a server on it.